Elena is a backend engineer who uses Claude Code in screen reader mode. A teammate recommends a command that stopped his terminal from flickering. When she types `/tui fullscreen`, Claude Code prints an explanation and nothing switches.

That result is expected. Fullscreen rendering is a research preview that draws Claude Code on the terminal's alternate screen buffer, but in screen reader mode Claude Code always uses the classic renderer. The one exception is an attached background session, which still renders fullscreen even in screen reader mode.

In any other screen reader session, `/tui fullscreen` produces the explanation instead of a switch. Elena has nothing to undo, because Claude Code leaves the saved `tui` setting unchanged. She can run `/tui` with no argument to hear which renderer is active.